Nobody at a small winery's wholesale portal has touched the reorder-reminder deployment, yet `ant apply`, the `ant` CLI command that syncs Claude API resources from files, keeps refusing it. An outdated CLI can be the cause. Some older versions mistake the `async_tools` field in the deployment response for an edit made outside the files. Updating to CLI version 2.18.0 or later avoids that false alarm.

One kind of refusal remains after the update. From 2.18.0 on, the command refuses a deployment that was paused or unpaused since its last apply, even when the server itself paused it after a failed run. Each time, verify that no one made other changes to your resources, which the flag would overwrite, then use it for that single apply:

```bash
ant apply --force
```